Someone at a cinema chain types distributor names, booking dates and revenue terms into a spreadsheet every time a film licensing agreement arrives. The sheet runs months behind, so a question like "which agreements end in March?" means opening files one at a time.

Claude can take over the typing. It can extract and categorize metadata, meaning the key descriptive facts of a legal document: the parties involved, dates, contract terms or specific clauses. Automated extraction of this kind organizes a large document set so that it becomes easier to search, analyze and manage. It is especially useful for contract management, compliance checks and creating searchable databases of legal information.

The chain's developer names the fields in the prompt (distributor, start and end dates, revenue terms, termination clause), sends each agreement to Claude, and stores the extracted values in a database that staff can query.